Before touching his company's large codebase, Yusuf wants the smallest Windows program that shows a video session join being reported. The Zoom plugin for Claude has a minimal Zoom Video SDK example in its Windows troubleshooting guide. It opens with these headers and a namespace macro:

```cpp
#include <windows.h>
#include <iostream>
#include "zoom_video_sdk_api.h"
#include "zoom_video_sdk_interface.h"
#include "zoom_video_sdk_delegate_interface.h"

USING_ZOOM_VIDEO_SDK_NAMESPACE
```

Its delegate, the class that receives callbacks, overrides `onSessionJoin()` and `onError(ZoomVideoSDKErrors err, int detail)`. Inside `main()`, with `sdk` created by `CreateZoomVideoSDKObj()`, the setup reads:

```cpp
ZoomVideoSDKInitParams params;
params.domain = L"https://zoom.us";
sdk->initialize(params);

sdk->addListener(new TestDelegate());

ZoomVideoSDKSessionContext ctx;
ctx.sessionName = L"test";
ctx.userName = L"Bot";
ctx.token = L"your-jwt";
ctx.audioOption.connect = false;

sdk->joinSession(ctx);
```

Yusuf replaces the token placeholder with his JWT. The example then runs a `PeekMessage`/`TranslateMessage`/`DispatchMessage` loop until `onSessionJoin()` fires.